**Q: Client-side or server-side tools if I want my agents' sense of elapsed time to stay current? Using the Claude Cookbook multi-agent latency setup.**

Client-side tools keep the clock fresher. In the Python recipe "Multi-agent teams under latency pressure and budgets", agents learn the time from a line such as `[elapsed 252s]` that the harness, meaning your code around the Messages API, adds to each request. Every client-side tool call hands control back to the harness, and the next request then carries an updated line. Server-side tools run within a single API call, where no new line can be added. The larger the share of an agent's work that passes through client-side tools, the more up to date its clock stays.